**Q: Same `thinking` value, two Claude models, two different outcomes. Bug?**

Not necessarily. On the Claude API, `thinking` is the field that configures thinking, and what happens with each of its values is defined separately for every model. Sending an identical value to two models therefore carries no guarantee of identical behavior.

Before filing a bug, look up both models in Anthropic's thinking configuration reference, which sets out what each model does with each value. Compare what you observed with what is specified for that exact model and value. If each model matches its own entry, the difference is expected, and the fix is to choose the `thinking` value per model in your request-building code instead of sharing one constant.